A restaurant reservation assistant has a tool of its own, named `wait`, that adds a party to the waiting list. Now the team is adding a slow menu-import job whose result arrives minutes after Claude requests it.

That job calls for async tools on the Claude API, on a model that supports them. A request whose `messages` hold a running result or a late result (the "still working" answer and the output sent afterward) needs the API's wait tool:

```json
{ "type": "wait_20261101", "name": "wait", "max_wait_seconds": 600 }
```

The restaurant's tool doesn't satisfy this requirement. Sharing the name doesn't make a custom tool count as the wait tool, and `tools` can't contain the two together. The team should rename its tool, for example to `add_to_waitlist`, and declare the API's wait tool beside it.